A lab manager at a veterinary clinic chain is looking at a spreadsheet of client accounts, and a handful of rows sit far away from all the others. She is tempted to delete them and move on. The statistical-analysis skill in Anthropic's Data Analyst plugin (in the anthropics/knowledge-work-plugins repository) tells Claude not to remove such values, called outliers, automatically. Claude is to investigate first and decide which of three things an outlier is. A data error, such as a negative age or a timestamp in the year 1970, is fixed or removed. An extreme value that is real stays in the data, and Claude considers robust statistics, for example the median instead of the mean. A value from a different population, as with enterprise versus SMB (small and medium-sized business) customers, is segmented out and analyzed separately.